**Q: Does the Data Analyst plugin have anything for stats, like outliers or hypothesis tests? And what about QA and dashboards?**

It has a skill, meaning a plugin component devoted to one subject, for each of those. In Anthropic's Data Analyst plugin (anthropics/knowledge-work-plugins), the `statistical-analysis` skill covers descriptive statistics, trend analysis, outlier detection and hypothesis testing.

Quality checks belong to `data-validation`, which covers pre-delivery QA, sanity checks and documentation standards. Dashboards belong to `interactive-dashboard-builder`, which covers HTML/JS dashboard construction with Chart.js, filters and styling. These three sit alongside the plugin's other skills, `sql-queries`, `data-exploration` and `data-visualization`.